# Design note: where `ANTHROPIC_CUSTOM_HEADERS` takes effect for the `ant` CLI

Our scripts call the Claude API with the `ant` command-line tool, and some traffic crosses a gateway that requires an extra HTTP header. `ant` adds such headers from the `ANTHROPIC_CUSTOM_HEADERS` environment variable, which holds one `Name: value` pair on each line. These are the decisions that follow from the variable's scope.

**Version.** Machines that rely on the variable run the latest version of `ant`, which the feature requires.

**Set per command, not exported.** `ant` is not the only reader of this variable. Once it is exported, Claude Code and programs that use the SDK in the same terminal send the headers too. Scripts therefore prefix the assignment to the command:

```bash
ANTHROPIC_CUSTOM_HEADERS="X-Environment: staging" ant --debug models list
```

The `--debug` flag shown here prints the request, so a developer can confirm which headers went out.

**Named profiles.** A command that uses `--profile` disregards `ANTHROPIC_BASE_URL` and any `Authorization` or `X-Api-Key` line in the custom headers. The exception is a command that has a key or token piped to it. For profile-based scripts, the gateway address goes in `--base-url` or in the profile's `base_url`.

**Google Cloud.** On Claude Models on Google Cloud (Anthropic managed), the CLI ignores `ANTHROPIC_CUSTOM_HEADERS`. Custom headers aren't available on that platform, so no script that targets it may depend on one.